Anthropic's dcf-model skill, in the anthropics/financial-services repository, requires a formula in every cell of a discounted cash flow (DCF) model's three 5×5 sensitivity tables: 25 cells each, 75 in total. Each formula recalculates the implied share price for its own combination of assumptions. Claude is told to write them programmatically with openpyxl, never skipping the step or leaving placeholder text. The skill's pseudocode loops over row and column values:

```python
for row_idx, wacc_value in enumerate(wacc_range):
    for col_idx, term_growth_value in enumerate(term_growth_range):
        formula = f"=<DCF recalc using {wacc_value} and {term_growth_value}>"
        ws.cell(row=start_row+row_idx, column=start_col+col_idx).value = formula
```